**Q: I'm new to AI governance work and just set up the ai-governance-legal plugin. A product manager wants to add an AI feature. Where do I start, and is this a sensible first thing to try?**

It fits well. In the anthropics/claude-for-legal repository, the plugin has a triage command for this situation:

```
/ai-governance-legal:use-case-triage
```

The command runs the proposed AI use case against your team's use case registry, the table in your practice profile that records use cases and their conditions, and sorts it as approved, conditional or not approved. The plugin's cold-start-interview skill suggests triaging one real use case from your backlog as the first task, calling it the fastest way to feel what the registry gives you.